**Is polling the only way to find out when a Managed Agents session goes idle? A cron job hitting the API every minute feels wasteful.**

Polling is one of three options. Managed Agents also supports webhooks: Anthropic sends a POST request to an HTTPS endpoint that you run whenever a Managed Agents resource changes state. Webhooks are an alternative both to polling and to holding an SSE (server-sent events) stream open.

For your case, register an endpoint in the Console under Manage -> Webhooks and subscribe it to `session.status_idled`. The notification is thin, carrying only the event type and resource IDs, so your handler fetches the session when it arrives. Each delivery is HMAC-signed, and the SDK's `client.beta.webhooks.unwrap()` verifies it.